**How to onboard one end customer for a ZDR application on the Claude API**

Use this procedure if Anthropic told you, as a Claude Platform vendor, that your customers (end customers) apply directly for zero data retention (ZDR) on Covered Models. It assumes that the two one-time steps are done: your traffic is separated and the Platform Zero Data Retention terms are accepted. The steps below repeat for each end customer.

**Create the user profile.** Each end customer gets a user profile with its access type set to `application`, which is the default value. The field name depends on the tool:

| Tool | Name |
|---|---|
| General field name | `access_type` |
| Java, PHP | `accessType` |
| C#, Go | `AccessType` |
| CLI | `--access-type` |

Attribute every request for that end customer with the user profile's ID.

**Prepare the customer.** Send the instructions for applying from a vendor's link first, so that the customer can gather what the application asks for.

**Create and send the enrollment link.** The link is made for the customer's user profile. Only an admin of the customer's Anthropic organization can apply, and a customer without an organization creates one from the link. The form is the Enterprise Frontier Safeguards application, found under **Programs** in the Verification Portal, and it serves customers who want only ZDR as well. A customer that Anthropic already approved links the user profile and skips a new application.

**Check for approval, then move the traffic.** These are the last two per-customer steps, in that order.